Go developers can't pass a Google credentials object to the SDK client for Claude Models on Google Cloud (Anthropic managed), since the Go SDK omits that option. In the other languages, the object goes in when the client is created and ranks ahead of Application Default Credentials. Java calls `.googleCredentials()`, Rust calls `.auth(credentials)`, C# sets `GoogleCloudClientOptions.GoogleCredential`, PHP passes `googleCredentials`, Ruby `google_credentials`, TypeScript `googleAuth`, and Python `credentials`.